**The October 8, 2025 update to Anthropic's Privacy Policy**

The Anthropic Privacy Policy update effective October 8, 2025 made two minor changes. It moved the effective date of the previous set of changes, which covered model training, data retention and technical information, from September 28 to October 8, 2025. It also clarified language in Section 10 (Legal Bases for Processing) about how Anthropic communicates with users and promotes its Services.